Testers at a home-renovation estimating company have a checklist of Claude features that their product and staff rely on. The infrastructure team announces that stored data will soon be encrypted with a company-held key and calls it a background change needing no review. One developer wonders if the checklist will still pass.

Her doubt is reasonable. The change is customer-managed encryption keys (CMEK), under which Anthropic encrypts certain data at rest with a key from the customer's AWS KMS, Google Cloud KMS, or Azure Key Vault. CMEK can switch some features off and alter others, and the affected set differs by product, such as Claude Platform or Claude Enterprise. Since an attached key cannot be removed or replaced, she should look up each checklist item in the CMEK coverage for the company's product before the key is attached.